Polling `client.beta.sessions.retrieve(session.id)` guards against the post-idle status-write race in Claude Managed Agents, where the queryable status lags the stream's idle event. This TypeScript tries up to 10 times, 200 ms apart:

```ts
let s
for (let i = 0; i < 10; i++) {
  s = await client.beta.sessions.retrieve(session.id)
  if (s.status !== 'running') break
  await new Promise(r => setTimeout(r, 200))
}
if (s?.status !== 'running') {
  await client.beta.sessions.archive(session.id)
}
```

The same check precedes a delete. A session still running after about 2 seconds is not archived; let it settle or escalate. While a workflow run is open, this status check is not enough.